Nadia manages a museum's education programme and has three jobs for Claude this week: rough notes that only she needs, an announcement that any staff member may weigh in on, and a plan for the four people organising a summer exhibition. She wonders whether all of it has to happen in one spot in Slack.

It doesn't. Claude Tag, which adds Claude to a team's Slack workspace as a member, works in three places. A DM is between one person and Claude, which fits her notes. A public channel is open to anyone on the team, which fits the announcement. A private channel is for a specific group, which fits the exhibition organisers. For either kind of channel, Claude has to be added first, by typing `/invite @Claude` in that channel's message box.